Watching an agent's quality in production is the purpose of online evals with custom LLM-as-a-judge evaluators, which Claude can add to an agent's config in LaunchDarkly. A user might ask for such an eval on a support-bot agent config, for instance. The capability belongs to the AgentControl skills included in the LaunchDarkly plugin in the Claude plugin marketplace.